**`disabledBuiltinTools` versus Auto mode rules**

`disabledBuiltinTools` is the Claude Desktop on 3P key to use when a tool must be blocked for certain. The rules in `autoModeRules`, which tune the Auto mode safety classifier, aren't the right place for that guarantee for two reasons: a model applies them, and an `allow` rule can overrule a `soft_deny` rule.